The chief operating officer of an engineering consultancy asks a simple question: what did each department get for the money it spent on Claude? The admin who has to answer can use the Claude Enterprise analytics dashboard, which, as Anthropic announced on July 2, 2026, shows usage and cost by group and by user.

Output appears directly next to its cost. The dashboard displays items such as artifacts created, files edited, and skills and connectors used, so the admin sees what was produced and what it cost in the same view. To match departments, the admin filters by SCIM groups, the user groups that the IT team already manages. Because those groups are reused, the breakdown follows the existing org chart, and the officer receives figures organized the way the consultancy is.